**Requiring a tool while using a thinking budget**

An application that insists on a tool call, either one specific tool by name or `any`, is forcing tool use. The Claude API doesn't allow that alongside extended thinking (`budget_tokens`). The `tool_choice` values that work with it are `auto` and `none`. A request that keeps the forced choice receives a 400 `invalid_request_error` with the text `Thinking may not be enabled when tool_choice forces tool use.`